**Cleaning up test secrets by deletion**

After an experiment with Claude Managed Agents (beta), a developer may want a test vault or a test credential deleted instead of archived. The API keeps those two actions apart, and deletion is the one that uses the `DELETE` method. For a single secret in a vault, the request is `DELETE /v1/vaults/{vault_id}/credentials/{credential_id}`, named DeleteCredential. For the vault, which is the container of credentials, the request is `DELETE /v1/vaults/{vault_id}`, named DeleteVault.